A trade association embeds its quarterly Zoom webinar in a members' portal, and Tomás, the contractor who built it, has drawn his own buttons for audience votes. He now needs a click on one of those buttons to reach Zoom as the member's vote.

In the Zoom Meeting Web SDK, a webinar attendee submits a poll answer through the polling client's `submitPollAnswer` method, as shown in the Meeting SDK webinars reference of the Zoom plugin in anthropics/knowledge-work-plugins:

```javascript
const pollingClient = client.getPollingClient();

await pollingClient.submitPollAnswer(pollId, [
  { questionId: 'q1', answerIds: ['a1'] }
]);
```

The first argument is the poll's ID. The second is an array of objects, each pairing a `questionId` with an `answerIds` array, so even a single chosen answer goes inside brackets. The IDs `'q1'` and `'a1'` are only examples; Tomás passes the IDs of the question and answer that the member picked.